**Q: We serve a chat product and a batch agent from one codebase. What regression test catches history rewrites before deploy?**

Add a replay step to CI. Keep one multi-turn capture for each traffic class, so one for chat and one for the agent, and replay each with `prefix_mismatch_behavior` set to `"error"`. On Claude API models with preserved thinking, such as Claude Mythos 5.2, a `thinking` block is valid only if the `system` prompt, `tools` and messages before it match its `signature`. A new prefix edit, such as a re-rendered system prompt or a trimmed old tool result, makes the replayed request fail, and the build fails with it. The capture needs several turns because the check concerns thinking replayed from earlier ones.